**Q: Which Claude models can run at the faster output speed? Is it all of them?**

No, fast mode (the Claude Platform option for up to 2.5x higher output tokens per second) covers five models, and their status differs:

| Model | ID | Fast mode status |
| --- | --- | --- |
| Claude Fable 5.2 | `claude-fable-5-2` | Available |
| Claude Mythos 5.2 | `claude-mythos-5-2` | Available |
| Claude Opus 5.5 | `claude-opus-5-5` | Available |
| Claude Opus 5.6 | `claude-opus-5-6` | Available on Claude Models on Google Cloud (Anthropic managed) and Claude Models on Google Cloud (Google managed) |
| Claude Opus 5 | `claude-opus-5` | Research preview |

Watch the Opus versions in particular. Claude Opus 5.6's fast mode availability is tied to the two Google Cloud offerings, while Claude Opus 5 has it as a research preview.